Gabriel, a machine learning engineer, exported an environment variable in his shell to override the request body that Claude Code sends. The jobs he then handed off to run unattended behaved as though the override didn't exist, so he ran everything in the foreground instead.

The variable was `CLAUDE_CODE_EXTRA_BODY`, a request-body override, and the unattended jobs were background sessions, full Claude Code conversations that run without a terminal attached. Before v2.1.206, background sessions ignored the override. In Claude Code v2.1.206, a `CLAUDE_CODE_EXTRA_BODY` value exported in the dispatching shell, meaning the shell that sessions are dispatched from, began reaching background sessions. For Gabriel, the order of steps was to export the variable first and then, in that same shell, open agent view (in research preview) and dispatch his tasks:

```bash
claude agents
```